# Forum answer: imports, approvals and a wrong trace link (Claude Managed Agents, PHP)

> *I'm building my first Managed Agent in PHP. Which classes do I import for the toolset, how do I get the `auto` policy, and why does my trace link point at the Default workspace when my API key belongs to another one?*

Start with the imports. The agent toolset is configured through five classes in one namespace, and you construct each with its static `::with()` method:

```php
use Anthropic\Beta\Agents\BetaManagedAgentsAgentToolset20260401Params;
use Anthropic\Beta\Agents\BetaManagedAgentsAgentToolsetDefaultConfigParams;
use Anthropic\Beta\Agents\BetaManagedAgentsAutoPolicy;
use Anthropic\Beta\Agents\BetaManagedAgentsWebFetchToolConfigParams;
use Anthropic\Beta\Agents\BetaManagedAgentsWebSearchToolConfigParams;

$toolset = BetaManagedAgentsAgentToolset20260401Params::with(
    defaultConfig: BetaManagedAgentsAgentToolsetDefaultConfigParams::with(
        permissionPolicy: BetaManagedAgentsAutoPolicy::with(),
    ),
    configs: [
        BetaManagedAgentsWebFetchToolConfigParams::with(enabled: false),
        BetaManagedAgentsWebSearchToolConfigParams::with(enabled: false),
    ],
);
```

Check your SDK version too. This code assumes PHP SDK 1.0.0 or later, and earlier versions require a `type:` argument on most `::with()` calls. Put `$toolset` in the `tools:` array of `$client->beta->agents->create()`.

The permission policy is nested two levels down. `BetaManagedAgentsAutoPolicy::with()` is the `permissionPolicy:` of the default config, and the default config is the toolset's `defaultConfig:`. Choosing `auto` gives your application a duty: a tool call may pause for approval, and the code streaming the session's events must send the decision. Send `deny` for runs that nobody is watching, and never wire in a blanket `allow`.

As for the link, the trace URL of a session (one run of your agent) combines a workspace segment with the session ID:

```php
echo "Trace: https://platform.claude.com/workspaces/default/agents/sessions/{$session->id}\n";
```

The word `default` suits an API key in the Default workspace and no other. Yours belongs elsewhere, so replace that segment with your workspace ID.